Audits and transactions can leave an accountant holding a spreadsheet designed by another person, such as a revenue recognition model for ASC 606 spread over many tabs. To get oriented, the accountant needs to see which schedule links to which, the path that data takes and which figures drive others. Claude in Excel produces that map of the workbook on request.